`redirect_uri` is the parameter sent during a Zoom OAuth token exchange that, according to the Zoom plugin's OAuth 5-Minute Preflight Runbook, must exactly match the Marketplace configuration. The match covers four parts of the URI: scheme, host, path and trailing slash. The runbook belongs to the partner-built Zoom plugin for Claude in the anthropics/knowledge-work-plugins repository.